**Q: Surely a fixed search-then-summarize pipeline answers literature questions as accurately as an agent does. Did FutureHouse find any difference?**

It did. FutureHouse, which builds Claude-powered agents for scientists, ran controlled studies and found that removing the agentic step "statistically significantly decreases the output accuracy of questions" compared to its full agent system.

Skarlinski of FutureHouse argued that many problems in science, especially those involving literature or many data sources, are nonlinear: "You need to think of some subhypothesis in order to answer a question, look at the quality of that information, and then evaluate it and maybe do a different search after. This process is fundamentally agentic. You can't do it with a linear workflow." The agentic step is that loop of evaluating results and deciding what to search next.